A freelance engineer is handing a Zoom Team Chat integration over to a marketing agency. Before the handover he wants to settle three things: how to keep the long-lived credentials, what the agency should do if the app's secret gets exposed, and how much access the app should request.

The team-chat skill in the partner-built Zoom plugin (repository anthropics/knowledge-work-plugins) has one OAuth recommendation for each. OAuth is the authorization scheme through which the app gets access to Zoom. Refresh tokens, which the app uses to obtain new access tokens, should be stored securely, encrypted at rest. Client secrets, the app's own credentials, should be rotated, meaning replaced, if they leak. Scopes, the permissions that the app requests, should be least-privilege, so the app asks only for what it needs. The engineer can write all three into his handover notes.